**Q: HR, FP&A and Accounting each count heads their own way at my company. I built a headcount recon skill in Claude Cowork. Is it only useful to me?**

Share it with those teammates. A custom `/headcount-recon` skill, saved after you've told Claude your rules for the reconciliation, carries three things: your cost-center map, your break categories (the types of differences among roster, plan and payroll, such as unplanned hires or miscoded contractors), and your loaded-cost assumptions. Once HR, FP&A (financial planning and analysis) and Accounting have the skill, all three teams reconcile from the same definition of a head.